The `probe` variant in the support-desk runbook of anthropics/single-agent-loop-kit is a pair of paid calls made ahead of the full run, one on a light task and one on a heavy one:

```bash
python3 evals/run_eval.py --variant probe --only t08
python3 evals/run_eval.py --variant probe --only t09
```

Together they prove that the credential and the chosen model work, and they supply the first real token counts for the example.